**Three timestamps in one OCSF event? What goes in `time`, `original_time` and `logged_time` for a Security posture activity?**

Two of them come from the activity's `created_at` field in the Claude Compliance API, and one comes from you. Under the Open Cybersecurity Schema Framework (OCSF) 1.6.0 mapping, `time` is the RFC 3339 `created_at` string converted to milliseconds since the Unix epoch and truncated to a whole number. `metadata.original_time` is that same string, untouched. `metadata.logged_time` is the moment you stored the activity (your `stored_at` value), also in milliseconds since the Unix epoch. In this sample, the fractional seconds `.517208` are cut down to `517` milliseconds in `time`:

```json
{
  "time": 1794495872517,
  "metadata": {
    "original_time": "2026-11-12T15:04:32.517208Z",
    "logged_time": 1794495910000
  }
}
```